# Design note: what a Linked billing connection depends on

Linked billing is a beta Claude API feature through which customers pay for the Claude usage in a product from their own Claude organization. This note records which parts of our setup we keep stable, and why.

**The app is permanent.** A connection, created when a customer links, functions only with the OAuth app that the customer linked. We will run Linked billing on a single production app for the whole time that we offer it.

**Testing can happen on that app.** New apps begin in testing, which lets us try linking on the production app with its test users. Registering a dedicated test app is also permitted. If we do so, it has separate connections, test users, status, and operator service account, so it needs its own setup.

**The operator service account is expensive to swap.** This non-human account bills our linked customers, either with its own credential or through a customer's access token. The effect of changing it depends on how a request authenticates:

- A customer access token that we already hold stops billing shortly after the change.
- A request made as the previous service account also stops billing shortly after the change.
- A request made as the new operator can still bill linked customers.

The third case has a condition. If we turn off operator-only authentication, only customers' own access tokens can bill. With that setting off, an operator change would stop the tokens we hold, and the new operator's own credential would offer no fallback. Before any operator change, we check that setting and count the customers whom we bill with their own tokens.